**Q: Why won't policy-redraft touch the rest of my policy?**

A: The `/regulatory-legal:policy-redraft` skill in Anthropic's claude-for-legal repository tells Claude, under what it calls scope discipline, to leave alone any section of the policy that the gap doesn't affect. The gap is the specific mismatch between a rule and the policy that the redraft is meant to close. The skill gives two reasons for staying inside it. A redraft that touches sections outside the gap looks like the AI opined on things it wasn't asked to opine on, and it makes the review harder.